Customer-managed encryption keys do not change normal access to local session transcripts in the Compliance API: organizations that use them receive transcripts of sessions on users' machines as usual. Behavior differs only while the key cannot be used. During that time, the messages endpoint responds with 503 Service Unavailable in place of transcript content. Session metadata continues to be listed.